`/legal-clinic:build-guide`, in Anthropic's legal-clinic plugin, handles the case where a guide for the chosen practice area already exists at `~/.claude/plugins/config/claude-for-legal/legal-clinic/guides/<practice-area>.md`. It tells the supervising attorney where the file is and offers three options: (a) revise it section by section, (b) start fresh and overwrite it, or (c) see what is there first.